**API and GitHub triggers with artifacts in Accept edits mode**

An API trigger starts a Claude Code cloud scheduled task through an HTTP POST to the task's endpoint, and a GitHub trigger starts it on repository events such as pull requests or releases. In Accept edits mode, runs started either way don't get to publish or republish artifacts without asking. Claude either asks first or can't make the change. The same outcome applies to any other case outside the no-prompt conditions. Cloud scheduled tasks, formerly routines, are in research preview.